Versioning is on and S3 Object Lock is off in the bucket that the setup file creates for Enterprise Frontier Safeguards (EFS, in beta) customer-owned storage on Amazon S3. For object versions under the `slab/` prefix, the bucket policy denies permanent deletes. Access is restricted in three further ways: public access is blocked, ACLs are off through `BucketOwnerEnforced`, and the policy refuses any request that arrives without TLS.